**We vendored a tool that pins a public key for verifying Anthropic's Access Transparency checkpoints. What should I compare that pinned key with?**

Compare its SHA-256 fingerprint with the published key fingerprints table in Anthropic's transparency log documentation. That table lists every key that signs checkpoints for the beta transparency log, and it sits outside the API, where the serving path cannot alter it.

Checking the pinned key only against `GET /v1/compliance/transparency_log/keys` is not enough. A key missing from the published table is not legitimate, whatever that endpoint returns. The same check applies to any key you hold locally, including one you saved from an earlier keys response. The fingerprint is the SHA-256 of the key's DER `SubjectPublicKeyInfo`, written as 64 lowercase hex digits.